`aws bedrock list-foundation-models` is the AWS CLI command that lists the Claude models available through Amazon Bedrock in a given AWS region. The full form, as recorded in the evaluation log of the Claude Cookbook guide "Retrieval augmented generation" (published July 2, 2024), is shown below. The `<region>` placeholder must be replaced with the desired region, such as `us-west-2`.

```
aws bedrock list-foundation-models --region=<region> --by-provider anthropic --query "modelSummaries[*].modelId"
```